**Q: I see `trig_01HnRsTuVwXyZaBcDeFgHjK7` on a cloud session in the Claude Compliance API. What is it, and where's the task's name?**

That is a `scheduled_task_id` value. The `trig_` prefix marks the ID of the Cowork scheduled task whose run started this remote session. The name isn't available from the session: no session field carries a task's name or its schedule.

Keep two limits in mind. The task behind the ID might no longer exist. And on sessions where the field is `null`, all you know is that no task is recorded; a task may still have started the session or run in it. The remote session endpoints are offered only to Claude Enterprise organizations, and coverage of some products is in beta.